**Availability reference: search results on Claude Platform**

Search results are content blocks of type `search_result` that let Claude attribute answers to a developer's own documents in RAG (Retrieval-Augmented Generation) applications. Each citation repeats the source and title that the developer attached to the block, in the same manner as citations to web search results.

**Status and platforms.** The feature is stable, not beta, on each of these platforms:

- Claude API
- Amazon Bedrock
- Amazon Bedrock (bedrock-runtime)
- Claude Platform on AWS
- Claude Models on Google Cloud (Anthropic managed)
- Claude Models on Google Cloud (Google managed)
- Microsoft Foundry

**ZDR.** Search results are eligible for ZDR (zero data retention). Restrictions apply to Covered Models.

**Supported models, by family.**

| Family | Model IDs |
| --- | --- |
| Fable | `claude-fable-5-2`, `claude-fable-5-1`, `claude-fable-5` |
| Mythos | `claude-mythos-5-2`, `claude-mythos-5-1`, `claude-mythos-5`, `claude-mythos-preview` |
| Opus | `claude-opus-5-6`, `claude-opus-5-5`, `claude-opus-5`, `claude-opus-4-8`, `claude-opus-4-7`, `claude-opus-4-6`, `claude-opus-4-5-20251101` |
| Sonnet | `claude-sonnet-5-6`, `claude-sonnet-5-5`, `claude-sonnet-5`, `claude-sonnet-4-6` |
| Haiku | `claude-haiku-5-5`, `claude-haiku-4-5-20251001` |

Two of these IDs end in a date, `claude-opus-4-5-20251101` and `claude-haiku-4-5-20251001`.

**Product differences.** Usage depends on which product receives the blocks. With the Messages API you may put them in a tool result or straight into a user message. Managed Agents takes them in tool results alone, expects `citations.enabled` to be `true` on every block, and leaves citations out of its `agent.message` events.